Trussi AI, the plugin that connects the Trussi roofing CRM (customer relationship management system) to Claude, limits what each person sees according to two things: role and branch. Its Claude marketplace listing states that it is "Scoped automatically by role and branch, so reps, production, and owners each see the right data." The scoping is described there as automatic.